**Q: One teammate's relayed approval previews get chopped short with an ellipsis, while mine show long commands. Same channel server. What differs?**

Check the Claude Code version. Clients before v2.1.211 cut `input_preview`, the permission request field showing the tool's arguments, to 200 UTF-16 units with a trailing ellipsis. Those older clients also relay `description`, the summary of the call, raw and unsanitized. Claude Code v2.1.211 or later sanitizes both fields and relays text whole up to 3,500 code points, keeping the start and end of anything longer. Unless you control the client fleet, your channel server should treat both fields as untrusted.

Channels, MCP servers that push events into a Claude Code session, are in research preview and require explicit enabling in Team and Enterprise organizations.